Kenji builds internal tools for an airline's support team. He is writing a web app for Zoom Contact Center that shows notes for whichever customer conversation an agent has open, and he wants to know how startup should go.

For the web app path, the Contact Center runbook in the Zoom plugin of Anthropic's knowledge-work-plugins repository lays out four steps:

1. Call `zoomSdk.config(...)`.
2. Call `getEngagementContext()` and `getEngagementStatus()`.
3. Subscribe to `onEngagementContextChange` and `onEngagementStatusChange`.
4. Persist state keyed by `engagementId`.

An engagement here is the customer conversation, and `engagementId` identifies it. Configuration comes first, and the runbook lists missing `config` capabilities as a cause of an app getting no engagement data. The two getters read the current context and status, the subscriptions report later changes, and keying state by `engagementId` keeps Kenji's notes with the right conversation.